**Threat-model schema in the vulnerability detection agent**

The `TM_SCHEMA` string in the Claude Cookbook vulnerability detection agent (published April 22, 2026, built with the Python Claude Agent SDK for `claude-opus-4-7`) fixes the shape of the threat model that the agent produces. It is Markdown with one title line and five numbered headings, always in this order:

```markdown
# Threat Model: <system name>
## 1. System context
## 2. Assets
## 3. Entry points & trust boundaries
## 4. Threats
## 5. Open questions
```

Both the first draft and the refined version written after the owner interview follow this layout.